**What's the base URL for the "Enterprise members API"? I can only find the Admin API.**

You found the right one, because there is no separate API. Claude Enterprise (claude.ai) user management runs on the Admin API, a single set of endpoints under `https://api.anthropic.com/v1/organizations/`.

The member and invite endpoints are the same ones that Claude Console organizations call. The group and custom-role endpoints also belong to the Admin API, but they exist only for Claude Enterprise organizations, so a Console organization cannot use them.

What does differ is authentication: the two organization types use different Admin API keys. A Claude Enterprise organization needs an Enterprise Admin API key whose scope matches the request, such as `read:members` for listing members.